**`get_organization` in the Zoho Books connector**

`get_organization` is a Zoho Books connector call that reads the organisation record. According to the Zoho Books reconciliation reference of the month-end-prep skill, part of Anthropic's small-business plugin, it returns three locale fields: `country_code`, `currency_code` and `fiscal_year_start_month`. The call is also one of two ways to obtain the `organization_id` that every connector call takes. The other is `list_organizations`.